Before a morning meeting, a production scheduler reads a page from the Claude for Manufacturing plugin and needs to know whether anything is left to do with it. The ending tells them. The plugin's rules require every command-center page, not only the first in a run, to close with one of two lines. A Published line gives the dashboard's name and URL. An Offered line says where to place the page, such as "save it over yesterday's," or where the last one lives. When a page should have been a dashboard and was not, it also says "The dashboard was not updated: [reason]." That fallback never stalls the run and never offers to publish later, so the scheduler should place the offered page themselves.